**Before and after: editing a repository agent's system prompt for Claude Opus 4.6**

This diff updates a prompt that was written for an earlier Claude model. `grep_repo` is the team's own code search tool.

```diff
- Default to using grep_repo.
- If in doubt, use grep_repo.
+ Use grep_repo when it would enhance your understanding of the problem.
+ When you're deciding how to approach a problem, choose an approach and commit to it.
+ Avoid revisiting decisions unless you encounter new information that directly
+ contradicts your reasoning. You can always course-correct later if the chosen
+ approach fails.
+ <use_parallel_tool_calls>
+ If you intend to call multiple tools and there are no dependencies between the tool
+ calls, make all of the independent tool calls in parallel. If some tool calls depend
+ on previous calls to inform dependent values like the parameters, call them
+ sequentially. Never use placeholders or guess missing parameters in tool calls.
+ </use_parallel_tool_calls>
```

**The removed lines.** On Claude Opus 4.6, a blanket default works better as a targeted instruction. The "If in doubt" line compensated for undertriggering in older models; such tools likely trigger appropriately now, so the line causes overtriggering. If the model is still overly aggressive, a lower `effort`, the parameter that guides thinking depth, is the fallback.

**The commitment lines.** Claude Opus 4.6 sometimes thinks extensively, raising thinking tokens and slowing responses. Explicit constraints on reasoning are one fix. Lowering `effort` is the other, and it cuts overall thinking and token usage.

**The tagged block.** This is a shortened version of a prompt that can lift an already high parallel-calling success rate to about 100 percent. The full version also asks Claude to maximize parallel calls for speed and efficiency, illustrated by 3 calls for 3 files. If this agent moves to Claude Fable 5.1 and runs long loops, the instruction should go out as a turn-scoped system message after each round of tool results.